The `ncr-writeup` skill in Anthropic's Claude for Manufacturing plugin takes inspection measurements from the quality system export (CSV/XLSX) rather than from the consolidated workbook. Its reason is that a nonconformance report (NCR) quotes the condition as measured, and that is the value the gage wrote, not the normalized one. Information about identity still comes from the consolidated dataset: which work order, which lot, and where the parts are.